**How much of a Claude agent can I hand off instead of building myself?**

I'm sketching an architecture and want to know my options, from most hands-on to least.

Think of it as a spectrum of delegation with three positions:

1. **Run the loop by hand.** Your code calls the Claude API, watches for `stop_reason: "tool_use"`, executes the requested tool, and feeds the output back as a tool result.
2. **Delegate the loop.** The tool runner, in beta across the Claude SDKs, handles the tool use / tool result cycle internally. You define each tool once, wrapping your own functions, and wait for the final message.
3. **Delegate the whole agent.** At the far end, managed agents hand the entire agent over to Anthropic.

The tool runner takes over the loop only, whereas managed agents take over the agent itself.